`BetaToolResultBlockParam.builder()` assembles a tool result in the beta API of the Anthropic Java SDK. Its `contentAsJson(Object)` method takes the object that a tool produced and passes it back to Claude. Its `toolUseId(...)` method receives the ID of the `BetaToolUseBlock`, the tool call being answered. The built value is wrapped as a content block with `BetaContentBlockParam.ofToolResult(...)`. In the code, `callTool` is the application's own dispatcher.

```java
private static Object callTool(BetaToolUseBlock toolUseBlock) {
    // Run the tool named by toolUseBlock.name() and return its result object.
    return new Weather("27C");
}

static class Weather {
    public String temperature;
    public Weather(String temperature) { this.temperature = temperature; }
}

BetaContentBlockParam toolResult = BetaContentBlockParam.ofToolResult(
    BetaToolResultBlockParam.builder()
        .toolUseId(toolUseBlock.id())
        .contentAsJson(callTool(toolUseBlock))
        .build());
```